**Lost cache hits in a conversation where Claude reasons**

If a long Claude API conversation stops getting cache hits after the application alters how Claude reasons, the alteration itself is worth checking first. Two actions matter here. One is changing the reasoning settings partway through, because a continued match depends on holding them steady. The other is removing reasoning blocks from past turns, which causes misses starting at the first block removed. Both are cases of prompt cache invalidation with thinking, the feature that lets supported models such as `claude-sonnet-5-6` work through a problem before replying. Cache read prices vary from one Claude model to another.